**Only a couple of cost techniques helped our Claude API app. Did we do something wrong?**

Probably not. Most cost levers don't fit any given workload, and Anthropic's own cookbook shows this in its worked example, where most failed to earn a place. The tool schemas were too small for tool search. The loops were too short for context editing or compaction. There was no numeric work for code execution. The levers that came closest on cost each gave back a correct answer.

This is the reason to build a cost profile first, showing where your spend actually goes, and to try the techniques that match it, one at a time against an eval.